Hoping to point a cloud bug hunt at his payment work, Deshawn typed a one-word hint and got an error suggesting a branch name instead of a review:

```text
/code-review ultra payments
```

The command starts ultrareview, the research preview cloud code review in Claude Code, and it reads a single word as a branch name or PR reference. Claude Code treats the text as a note, meaning a description that Claude relates the findings to, only when it has more than one word and isn't a branch name or PR reference. Because of this rule, a mistyped branch name gets an error suggesting the closest branch instead of launching with the typo as a note.

Deshawn can get his hint through by writing a phrase:

```text
/code-review ultra check my payment changes
```

The review then covers his current branch, with the phrase kept as a note.